**I've written a TypeScript desktop driver with typing and key presses for Claude's computer use tool. How do I actually run it?**

Construct it with a `confirm` callback, then give it to the tool runner, which runs the agentic loop. The TypeScript SDK's beta `BetaAbstractComputerToolset20260801` class requires `confirm` for a driver implementing `type` and `key`, unless `configs` turns those tools off.

```typescript
const client = new Anthropic();
const desktop = new MyDesktop(display, {
  confirm: (ctx) => askUser(`Allow the "${ctx.member}" tool?`)
});
try {
  const runner = client.beta.messages.toolRunner({
    model: "claude-opus-5-6",
    max_tokens: 1024,
    tools: [desktop],
    messages: [{ role: "user", content: "Open the calculator and compute 17 * 23." }]
  });
  for await (const message of runner) {
    console.log(message);
  }
} finally {
  await desktop.close();
}
```

`MyDesktop` is your subclass, `display` your desktop wrapper, and `askUser` your function that prompts a person. This `confirm` asks before every call. The `finally` block closes the driver even after an error.